**Advanced file analysis sandbox: default approval behavior**

The advanced file analysis sandbox, the isolated local VM where Claude runs code on attachments in Chat in Claude Desktop on third-party (3P), executes commands without an approval prompt by default. With network access (Claude Desktop 2.42304.0 or later), a command can upload anything the sandbox can read to a host in `allowedEgressHosts`, and it can run whatever it downloads from such a host. Setting `"Bash"` to `"ask"` in `builtinToolPolicy` makes Claude ask before each command, and that policy covers tasks and Code sessions too.